**What is the right way to shut down a misbehaving agent on Google Cloud?**

*Writing our runbook for Claude Managed Agents (beta) on Claude Models on Google Cloud (Anthropic managed). What are the steps?*

Revoking Google Cloud access stops neither running sessions nor scheduled deployments, so use this sequence:

1. Send `user.interrupt` by itself.
2. For a scheduled agent, pause the deployment, or archive it to end the schedule permanently.
3. Rotate any possibly exposed key at the service that issued it.
4. If workflow runs are open, send a `user.message` asking the agent to stop them, since interrupts don't end runs.
5. Wait for `idle`, because running sessions cannot be archived or deleted.
6. Archive the session to keep its history, or delete it.

Interrupting does not reverse anything the agent already did or sent.